**Q: We use Claude Platform on AWS, and a sister team uses Claude Models on Google Cloud (Anthropic managed). What does each of us put in the Anthropic Terraform provider block?**

Both of you set `platform` in the `anthropics/anthropic` provider (beta), plus that cloud's identifiers and `workspace_id`. For Claude Platform on AWS:

```hcl
provider "anthropic" {
  platform       = "aws"
  aws_region     = var.aws_region
  aws_account_id = var.aws_account_id
  workspace_id   = var.workspace_id
}
```

For Claude Models on Google Cloud (Anthropic managed):

```hcl
provider "anthropic" {
  platform             = "google_cloud"
  google_cloud_project = var.google_cloud_project
  workspace_id         = var.workspace_id
}
```

Declare the variables referenced in each block yourself. Neither block includes `organization_id` or `profile`, because both platforms refuse them. Claude Managed Agents on Amazon Bedrock is a separate setting, `platform = "bedrock"`.